**I'm sketching the UI for a Zoom Video SDK client in GTK and would like a starting point. What widgets does the Zoom plugin's sample window actually have?**

The GTK example in the partner-built Zoom plugin (anthropics/knowledge-work-plugins) defines `MainWindow` as a subclass of `Gtk::Window` and creates its widgets with `Gtk::make_managed`. Three `Gtk::ComboBoxText` selectors choose the camera, microphone and speaker. Two buttons are labeled "Join Session" and "Leave Session". Two `Gtk::DrawingArea` widgets show self video and remote video, with SDL embedded in them:

```cpp
m_cameraCombo = Gtk::make_managed<Gtk::ComboBoxText>();
m_micCombo = Gtk::make_managed<Gtk::ComboBoxText>();
m_speakerCombo = Gtk::make_managed<Gtk::ComboBoxText>();

m_joinButton = Gtk::make_managed<Gtk::Button>("Join Session");
m_leaveButton = Gtk::make_managed<Gtk::Button>("Leave Session");

m_selfVideoArea = Gtk::make_managed<Gtk::DrawingArea>();
m_remoteVideoArea = Gtk::make_managed<Gtk::DrawingArea>();
```